`ant beta:vaults:credentials archive` is the middle step in re-authenticating the Sentry triage quickstart for Claude Managed Agents. A `list` call first finds the credential ID, and `./agents/setup.sh` is re-run last. Since the vault no longer lists an active credential for the MCP URL, the setup script opens the browser again. The vault ID is in `claude-lock.json` under `./vaults/sentry-triage.yaml`.

```bash
ant beta:vaults:credentials list --vault-id <vault-id>      # find the credential ID
ant beta:vaults:credentials archive --vault-id <vault-id> --credential-id <credential-id>
./agents/setup.sh
```